**Worked Example: Finding Zoom Users by First Name**

Suppose a developer wants every Zoom user with a given first name and plans to get them through the Zoom REST API. The user management example in the rest-api skill of the partner-built Zoom plugin, a Claude plugin kept in Anthropic's knowledge-work-plugins GitHub repository, lists three pitfalls. Each one bears on this job.

**Step 1: Check whether a direct filter exists.** The natural plan is a single request that filters on first name. The plugin's example cautions that "Search by first name" is not always supported as a direct filter. Where it is missing, the developer may need to page through the users and filter client-side, which means fetching the list in successive batches and comparing names in the developer's own code.

**Step 2: Weigh page size against plan limits.** Paging brings in the page size, the number of users returned in each batch. The example names this pitfall in five words, "Page size vs plan limits", and gives no figures for either. The developer should treat the plan's limits as something to check when settling on a page size.

**Step 3: Confirm the app's scopes.** Scopes are the permissions that an app has been granted. According to the same example, admin-only scopes are needed for many user operations, so the developer should confirm which scopes the planned calls require.

Where no direct filter is available, the resulting design reads each page of users in turn and keeps only those whose first name matches.